Merging duplicate member records across a yoga studio chain takes an agent hours. The developer began listing every moment it should stop and ask, reached case nineteen and realized the list would never be complete.

The agent uses Claude Fable 5, whose instruction following makes enumeration unnecessary. In long-running workflows, a compact checkpoint prompt defines when pausing is right:

```text
Pause for the user only when the work genuinely requires them: a destructive or irreversible action, a real scope change, or input that only they can provide. If you hit one of these, ask and end the turn, rather than ending on a promise.
```

Three categories replace the list. Permanently deleting a member is destructive. Extending the job to billing records is a real scope change. Knowing whether two similar names are one person may be input only the owner has. In those cases the prompt has the model ask and end its turn.